**Three endpoint types, one setting at client creation**

An SDK application decides which kind of endpoint it talks to when it constructs its client. On Claude Models on Google Cloud (Google managed), three endpoint types exist, and the choice is made like this:

- The recommended global endpoint is reached by passing `"global"`.
- A multi-region endpoint is reached by passing either `"us"` or `"eu"`.
- A regional endpoint is reached by naming one region, for example `"us-east5"`.

The setting that carries this choice is the client's region value.